**Q: Can Claude start merging and folding as soon as it has its verdicts in single-agent-loop-kit?**

Not before the person has seen them. A verdict is the decision the audit assigns to each agent, such as `fold` (turn it into a skill or tools in the main agent) or `as-tool` (keep its context and call it like a tool). The audit step in Anthropic's single-agent-loop-kit states the rule directly: "Do not build on a verdict the person has not seen." Claude shows the verdicts at the check-in and asks, "Are these verdicts right?" Once the person agrees, Claude ticks "Verdicts agreed" in the status list of the plan, `single-loop/PLAN.md`.